An operations analyst at a publisher wants a total of how often staff use skills. His plan is to add up every row of the plugin report, counting on the catch-all row to hold whatever is left over.

That sum would miss activity. On the Claude API's beta Get Plugin Usage endpoint, `GET /v1/organizations/analytics/plugins`, skill use recorded without any plugin appears in no row at all. The `third-party` bucket does not pick it up, because that row is for plugins whose name the reporting client did not provide. Outside the sessions that the Claude desktop app runs, the missing activity can include skills enabled on a member's account. For tracking skill use, the analyst should call the organization analytics `/skills` endpoint instead of `/plugins`.